Rafael is connected over SSH to a build server and starts Claude Code there. No browser window appears on his laptop, and the sign-in link wraps over several lines of his narrow terminal, so clicking it doesn't work.

Claude Code's login screen has a shortcut for this. When the browser doesn't open automatically, pressing `c` copies the OAuth URL, which is the sign-in link, to the clipboard, and he can paste it into a browser manually. The shortcut also covers a URL that wraps across lines in a narrow or SSH terminal and can't be clicked directly.

Remote and SSH sessions add another possibility: the browser may open on the wrong machine. In that case Rafael copies the URL displayed in the terminal and opens it in the local browser on his laptop.